**Q: So I deleted one vault in Claude Managed Agents and my endpoint got a whole burst of webhooks. I expected exactly one. What happened?**

Deleting a vault emits `vault.deleted` and also one `vault_credential.deleted` for each credential the vault held. If your endpoint subscribes to both types, a vault with three credentials produces four events.

The lifecycle events come in two sets. Vaults emit `vault.created`, `vault.archived` and `vault.deleted`. Credentials emit `vault_credential.created`, `vault_credential.archived` and `vault_credential.deleted`.

Credential archive and delete events fire on either path: when you act on the credential directly, and when the action comes through its vault. Archiving a vault therefore shows up as `vault_credential.archived` too. A handler for credential events shouldn't assume that someone touched that individual credential.